**If I publish something with the Send plugin for Claude, can it live on my own domain? And will I know when someone looks at it?**

Yes to both, according to Send's Claude marketplace listing. Send is a plugin that publishes HTML created in Claude as a sharable link, and the listing offers direct upload hosting on your domain. It also says you get notified in Gmail when your web site is opened. Two other features are listed alongside those: custom HTML templates, and the ability to create from mobile. These four points are claims made in the plugin's listing, which names Gmail specifically as the place where the notification arrives.